**Which Claude skill writes a competitor brief or a campaign brief**

To have Claude weigh a rival's public materials against your own positioning and produce a comparison brief, run `/competitive-brief`. To turn a goal into a drafted campaign brief, run `/campaign-plan`. Both skills ship in Claude's Marketing plugin, which also covers drafting content, holding brand voice and reporting on performance. Availability can depend on your admin if plugins are admin-managed, and in Claude Cowork a plain prompt can still produce a competitive comparison when the plugin is missing.